To see how much each optimization affects a voice assistant built on ElevenLabs and Claude, a developer can follow a tutorial that includes performance metrics and comparisons at every step. Its lessons cover transcribing speech with ElevenLabs, generating Claude responses while measuring latency, cutting time-to-first-token (the delay before a response's first token) by streaming, and streaming text-to-speech so that audio plays sooner. The tutorial is the Low Latency Voice Assistant Notebook of the ElevenLabs <> Claude cookbook in Anthropic's claude-cookbooks repository.